Why do some Claude model names end in a date while others do not? With Claude Haiku 4.5 on the Claude API, the dated `claude-haiku-4-5-20251001` is a pinned snapshot and the undated `claude-haiku-4-5` is an alias pointing to it. Developers looking for the general explanation of IDs, aliases and snapshots will find it on the Claude Platform documentation page titled Model IDs and versioning, whose URL is https://platform.claude.com/docs/en/about-claude/models/model-ids-and-versions.